**`claudeTag.slackWorkspaces` (Anthropic TypeScript SDK, beta)**

`client.beta.organization.claudeTag.slackWorkspaces` has three beta methods in the Anthropic TypeScript SDK for Claude Tag Slack workspaces. `retrieve` sends GET /v1/organizations/claude_tag/slack_workspaces/{id} and `update` sends POST to that path, each returning `BetaClaudeTagSlackWorkspace`. `list` sends GET /v1/organizations/claude_tag/slack_workspaces and returns `BetaClaudeTagSlackWorkspacesPageCursor`. Unlike `slackChannels`, this resource has no `create` method and no `delete` method.

```typescript
await client.beta.organization.claudeTag.slackWorkspaces.retrieve(id, { ...params });
await client.beta.organization.claudeTag.slackWorkspaces.update(id, { ...params });
await client.beta.organization.claudeTag.slackWorkspaces.list({ ...params });
```